**Q: Same pipeline, two plugins. One went live for members right after the upload, and the other is still on last month's build. What's different between them?**

Check whether each plugin is pinned. In the Claude Enterprise Plugins API, setting a plugin's `served_version_id` pins it to that version, and the plugin's `served_version_pinned` field shows the state.

For a plugin that is not pinned, a new version is normally served as soon as it is stored. That carries a risk: when content scanning is on, members can lose the plugin.

For a pinned plugin, the upload is stored but not served until someone chooses it as the served version. Through the API, that means sending the new version's ID as `served_version_id` to `POST /v1/organizations/plugins/{plugin_id}`. A pinned plugin cannot be unpinned, either through the API or in claude.ai.